**Anthropic's buying agent**

Anthropic's buying agent is a Claude-powered sales agent built on Claude Managed Agents (beta). Carl Johnson, a sales development leader at Anthropic, described it in an article dated September 30, 2026, as taking a prospect from "I want Claude for my company" to a completed purchase. Using the agent is optional. Anthropic intentionally left the experience opt-in, so each customer decides at the start whether to talk to the agent or to a sales rep.